Proposals are the unapplied changes in a Claude API cost report from `/claude-api cost-optimize`. A lever (one way to cut spend) remains a proposal in either of two cases: the user did not approve its measurement runs, or it is a tradeoff lever that still needs an eval. Tradeoffs are budgets, effort, model choice and multi-model architectures, which exchange cost for intelligence. Each proposal states its expected savings along with its published quality cost.